Anneke, an engineer, finds that Claude's analysis code can't use the Windows software or NVIDIA card on her non-Arm PC.

Claude Science defaults to a virtual machine on Windows and offers two alternatives. **Run directly on this PC**, under **Compute** after selecting the PC, lets code use Windows software, all cores, or the NVIDIA GPU. For her PC it needs Claude desktop app version 19.28495 or later and Windows 11 24H2 or later with the November 2026 update. On Team and Enterprise plans, an Owner must allow it. Files are less protected than in the virtual machine, malicious code could reach them, and code can permanently delete files in added folders.

Connecting to WSL (Windows Subsystem for Linux) suits large files, large jobs, or the NVIDIA GPU. Anneke needs her Windows software, so she runs code directly.